**Q: I figured I'd save a round trip and pass `include_inherited=true` when updating a Slack channel through the Claude Tag API, so I'd get the effective settings back. I got a 400 instead. Why?**

The `include_inherited` parameter works on reads, not writes. In the Claude Tag API (beta, for Claude Enterprise organizations), sending it with a channel setup or with a channel or workspace update returns `400`. Responses to those writes always hold stored values, meaning what the channel or workspace itself keeps, without inheritance applied. Drop the parameter from the update, then make a separate `GET` with `include_inherited=true` to see what applies. The other cause of a `400` from this parameter is a value that isn't a boolean.